**Which errors should I handle when updating an RBAC group?**

I'm writing error handling for the Claude API's group rename call. Are there endpoint-specific codes, and where in the response do I read them?

**Answer:** Update RBAC Group (`POST /v1/organizations/rbac_groups/{rbac_group_id}`) lists one specific code, `sandbox_egress_restricted`, which comes with HTTP status 403. You'll find the code in the response body as the value of `error.details.error_code`, so check that field. Your handler shouldn't stop there, because this endpoint, like any method, can also return the Claude API's general HTTP errors.

The RBAC Groups API is for Claude Enterprise organizations only, and it can't modify groups provisioned by an identity provider (source type `"scim"`).